Three coordinators at a nonprofit keep messaging each other "are you in the grant plan right now?" before touching a shared Claude artifact. Artifact presence removes the need to ask. It shows users who else in their organization has an artifact open, together with live activity in it.

The feature is on by default on both Claude Team and Enterprise plans, so if the coordinators see nothing, their Owner should check whether it was switched off. The toggle is in Organization settings > Artifacts, where it can be turned on or off. It has one dependency: Artifact presence applies only while Artifacts itself is on for the organization.